The Meeting SDK Bot (Linux) guide in the Zoom plugin for Claude lists four situations that call for a Zoom Meeting SDK bot:

- You need to be visible in the participant list.
- You want to interact with meeting features such as chat and reactions.
- You need local recording control.
- You are processing your own meetings or have user consent.

For invisible, read-only access, the guide points to an alternative, an RTMS bot.